A cloud administrator whose company runs Office agents through Amazon Bedrock built a chart of files that people attach to their requests. It stays empty, and he has been rechecking his collector settings.

His configuration isn't the cause. The chart depends on the `file.upload` span, which Office agents send to a custom OpenTelemetry collector only when users sign in with a Claude.ai account. File upload isn't available on direct provider deployments, meaning Amazon Bedrock, Google Vertex AI or a gateway, so the span never appears there.

In a Claude Enterprise organization, where users do sign in through Claude.ai, each individual file upload produces one `file.upload` span with SpanKind CLIENT. It is a child of the `agent.query` span, the root span for one user turn, so a turn with three attachments yields three such spans.